A sales operations lead is responsible for keeping his team's HubSpot data current. Some reps want to do their daily work through Claude, and he has one concern: will a call logged in a conversation reach the CRM, or will someone have to copy it over by hand later?

The marketplace listing for the HubSpot Sales plugin for Claude answers this in one sentence: "Everything writes back to HubSpot." According to the listing, what users do through the plugin ends up in HubSpot rather than staying only in Claude.

That statement follows the listing's description of the plugin's skills, which include importing contacts and deals, logging calls, and updating records by describing what happened. Going by the listing's claim, when a rep describes a finished call to Claude through the plugin, the log and the record updates are written to HubSpot.